A blocked domain in a Claude Tag bundle can shut off an Anthropic host that Claude Code's self-hosted Agent Proxy allows by default, such as `code.claude.com`. The block overrides the default in the sessions that the bundle applies to. If another bundle allows the same host, check which entry takes precedence. Take care with `claude.com`: blocking it with no path pattern blocks every path on it.